**Why a session can spend tokens on something it never used**

A Claude Code session can carry extra tokens even when the user never touches the feature responsible for them, and the user's usage is charged for those tokens all the same. One cause is an enabled plugin. Being enabled is enough for a plugin to contribute tokens to each session, so a plugin that sits idle is not necessarily free.